An instruction such as "Compile yesterday's orders into report.md." is stored on a Claude Managed Agents deployment (beta) as a `user.message` event:

```json
{
  "content": [{"text": "Compile yesterday's orders into report.md.", "type": "text"}],
  "type": "user.message"
}
```

An update may supply between 1 and 50 events. Because the list is replaced whole, any existing event that should stay has to be sent again, and the list can never be cleared. The parameter is `initial_events` on the Claude API's Update Deployment endpoint, `POST /v1/deployments/{deployment_id}`.